A short brief is enough for Claude Code to produce a new presentation, delivered as a Claude Slides artifact. The skill that builds it is `/slides`, as in `/slides a quarterly review of the platform team`. If the command is absent, check three conditions: the version must be v2.1.265 or newer, the session must have artifacts available, and your account must have the Slides template. Different requirements apply to Claude Desktop when it runs on a third-party provider.